**Beta request types, non-beta model constant: mixing namespaces in C#**

Not every type in a C# program for the beta tool runner, which runs tools automatically in the Claude C# SDK, comes from a beta namespace. Anthropic's example takes the request and schema types from `Anthropic.Models.Beta.Messages`, yet takes the type behind `Model.ClaudeOpus5_6` from `Anthropic.Models.Messages`. Three `using` aliases settle this, named `MessageCreateParams`, `InputSchema` and `Model`.

```csharp
using System.Text.Json;
using Anthropic;
using Anthropic.Helpers.Beta;
using Anthropic.Models.Beta.Messages;
using MessageCreateParams = Anthropic.Models.Beta.Messages.MessageCreateParams;
using InputSchema = Anthropic.Models.Beta.Messages.InputSchema;
using Model = Anthropic.Models.Messages.Model;
```